Files first, limit last: that order keeps you from losing session data once a rollback of self-hosted Claude Managed Agents is behind you. Before either action, check that the deployment no longer runs 0.17.x or earlier and that a full idle period, for example 7 days, has gone by since any restored backup. Then copy the `/workspace` files worth keeping. Only afterward do you reapply your recorded limit, which turns idle cleanup on again.